**Where Claude Code stores the choice to read `AGENTS.md`**

Whether Claude Code reads `AGENTS.md` files is decided by the **Project instructions** setting, and that setting is stored as an option of a built-in plugin. Plugins built into Claude Code save their options in the shared plugin configuration key, under an ID that ends in `@builtin`. For this setting, the option is `instructionFiles`, so the full location in the settings file is `pluginConfigs["cc-plugin-agents-md@builtin"].options.instructionFiles`.